**A friend showed me a Claude reply that seemed to include details about me. Isn't Anthropic supposed to block that completely? What can I do?**

Anthropic uses techniques that can reduce the likelihood of Claude reproducing data from its training data. It describes this as lowering the likelihood and makes no claim that reproduction is prevented entirely. If you are concerned that your personal data was included in a response provided by Claude, you can contact Anthropic about it. Send as much relevant detail as you can, such as a screenshot of the reply and the prompt used, so the request can be assessed. This route is described in Anthropic's privacy guidance for consumer products such as Claude Free, Pro and Max.